Anthropic's article "Building effective human-agent teams" (June 24, 2026) lists four practices that make up building trust with agents at Anthropic. Humans review agent work manually in the beginning to vet quality, provide feedback and design task verification checklists. They tell the agent to use a "verifier" agent to check its work as part of the task. They build in reflection by asking agents to review their own misses so work improves over time. They also track which kinds of tasks each agent has earned autonomy on, expanding scope per task type after repeated successes.